Can a client watch a tool call or an MCP result take shape piece by piece on a Claude Managed Agents (beta) stream? It cannot, because tool use, tool results, and MCP results are never previewed. What does render incrementally is the assistant's text, and each connection receives it for one thread only, the thread it is streaming. This "one thread, text only" boundary is a limitation of event deltas, the opt-in feature that emits `event_start` and `event_delta` events while the model is generating.